**Q: What do I need installed for the Sentry triage quickstart on Managed Agents, and will Claude just pick a project for me?**

You need `uv`, the `ant` CLI 2.0+, `jq`, and Claude Code. Sign in once with `ant auth login`, a login the `ant` CLI and the SDK share, or put only `ANTHROPIC_API_KEY` in `.env`.

The quickstart's `skill.md` tells Claude not to pick for you. Claude is to list the organizations and projects you can access with the Sentry plugin's MCP tools, asking you to run `/mcp` and sign in if the plugin's `sentry` server is not authenticated. It is then to ask you to choose the target rather than infer a production project, and to ask before leaving the cron deployment active.